# Timeline of a build in riv2025-long-horizon-coding-agent-demo

Anthropic's GitHub repository anthropics/riv2025-long-horizon-coding-agent-demo was built for the AWS re:Invent 2025 demo and is now archived and unmaintained. It holds an autonomous coding agent that builds full-stack apps from GitHub issues. Its ONBOARDING.md describes a CDK-first phase flow, in which the AWS CDK infrastructure is deployed before the full application code is written.

**Phase 1.** The agent sets up the monorepo, the shared Zod schemas and `tests.json`, the file that tracks which tests pass or fail.

**Phase 2a.** It writes the CDK stack and stub Lambda handlers, then commits and pushes. The push triggers the `deploy-infrastructure.yml` workflow.

**Wait.** The agent polls `deploy-state`, a parameter in AWS SSM Parameter Store, until `status=succeeded`.

**Phase 2b.** It reads `ApiUrl` from deploy-state and implements the full Lambda handlers.

**Phase 3.** It creates `frontend/.env` with `VITE_API_URL` and builds the full frontend.

**Phase 4.** It writes and verifies tests, using Playwright for the frontend and `backend-verify.cjs` for the backend.

The ordering is also the incentive. ONBOARDING.md calls this "phase completion": every phase has a clear deliverable, and that deliverable unlocks the next phase. The phases are set out in `prompts/system_prompt.txt`.

The wait step depends on deploy-state, which bridges the CDK deployment running in CI/CD and the agent's awareness of what is deployed. It is one of three SSM parameters through which the agent reads and writes state:

- `/claude-code/current-issue` holds the number of the issue being built.
- `/claude-code/session-id` holds the active session ID.
- `/claude-code/infra/deploy-state` holds the deployment status JSON from the CDK workflow.